Running a public OIDC discovery endpoint is not the only way to federate a SPIFFE trust domain with the Claude API. The prerequisite can be met either by that endpoint or by an exported JSON Web Key Set (JWKS), which publishes the trust domain's JWT signing keys. A team taking the second route registers the exported JWKS directly on the Anthropic federation issuer. Workload Identity Federation calls this mode `inline`.